**Who does what in a Claude bash tool round trip**

The bash tool lets Claude request shell commands through the Claude API, and the work is divided unevenly between the model and the developer's code.

| Task | Owner |
| --- | --- |
| Choosing the command | Claude |
| Running the shell process | Application |
| Enforcing a timeout | Application |
| Safety checks | Application |
| Returning output | Application |

**Declaring the tool.** New integrations use `bash_20250124`, the current version. It needs no beta header, and every model from the retired Claude Sonnet 3.7 onward accepts it, including all current Claude models. The older `bash_20241022` is tied to the retired October 2024 Claude Sonnet 3.5 model, requires `anthropic-beta: computer-use-2024-10-22`, and is exposed only in the SDK's beta namespace.

**Picking out calls.** A content block is a bash request when its `type` is `tool_use` and its `name` is `bash`. The application runs the `command` from the block's `input` and writes one `tool_result` per block, copying the block's `id` into `tool_use_id`. All results travel together in the next `user` message.

**Continuing.** The follow-up request repeats the conversation and keeps the tool declared, as in this Python SDK call:

```python
response = client.messages.create(
    model="claude-opus-5-6",
    max_tokens=1024,
    tools=[{"type": "bash_20250124", "name": "bash"}],
    messages=[
        {"role": "user", "content": "How many lines are in notes.txt?"},
        {"role": "assistant", "content": [{
            "type": "tool_use",
            "id": "toolu_01A09q90qw90lq917835lq9",
            "name": "bash",
            "input": {"command": "wc -l notes.txt"},
        }]},
        {"role": "user", "content": [{
            "type": "tool_result",
            "tool_use_id": "toolu_01A09q90qw90lq917835lq9",
            "content": "42 notes.txt\n",
        }]},
    ],
)
```

Claude's reply either requests a further command in the same session or completes the answer. The application repeats the cycle while `stop_reason` is `tool_use`.